`external_user_details` holds most of the details on a Claude Platform user profile, the record for one end customer. Its fields are `entity_type`, `country`, `reference_id`, `onboarded_at`, `account_status`, `name_hash` and `email_hash`. Alongside it, a request to `POST /v1/user_profiles` can send `access_type`, `name` and `metadata`. All of these are optional, with one exception: an end customer who buys API access from you needs `access_type` set to `passthrough`.